**`group_by[]=organization_id` and `organization_ids[]`**

`group_by[]=organization_id` and `organization_ids[]` are parameters of the Usage and Cost Analytics API (beta) that only a parent organization's key can use. That key has the `read:analytics` scope and is created at the parent organization level. With it, both endpoints report across child organizations (those linked under the parent), and each row sums them by default. `group_by[]=organization_id` gives every child its own rows. `organization_ids[]` restricts the report to the children whose IDs are listed, and an ID that isn't one of the parent's children matches nothing.